The `/matter-update` skill in Anthropic's litigation-legal plugin includes a notification flag linked to a matter's `materiality` field. It applies when two things are true: the field moves to `reserved` or `disclosed`, and the matter did not previously carry a reserve or disclosure. In that case the skill tells Claude to flag the event as requiring finance / audit-committee notification, following the materiality thresholds kept in `~/.claude/plugins/config/claude-for-legal/litigation-legal/CLAUDE.md`.